A project coordinator has a long list of review comments on a pitch book and only a few hours before it goes to the client. He has to decide which comments block delivery and which rank lower.

The ib-check-deck skill, part of the Pitch Agent plugin in Anthropic's anthropics/financial-services repository, answers with a severity classification of three levels. Critical issues must be fixed before client delivery. Important issues should be fixed. Minor issues are polish items.

Only the Critical level is tied to client delivery, so those comments come first on his list. A number mismatch across slides is an example of a Critical issue, a missing chart source is Important, and a date format variation is Minor. The skill's Deck Check Report template uses the same three levels for its Summary counts and its issue sections.